`output_format=Order`, where `Order` is a Pydantic model or other class, carries over unchanged from 0.x to 1.x of the `anthropic` Python SDK. A type is the one form still taken by the `parse()`, `stream()` and `tool_runner()` helpers and by the non-beta `messages.count_tokens()`. The beta token counter falls outside this rule: `beta.messages.count_tokens()` accepted only a dict in the past and has no `output_format` parameter in 1.x.

```python
client.beta.messages.parse(..., output_format=Order)  # valid in 1.x
```